Shipping compiled code to users, as with a desktop app, mobile app, on-prem server or CLI tool, brings GPL, LGPL, MPL and EPL into play, since each triggers on distribution; attribution for permissive licenses matters as well. Hosting the software as SaaS shifts attention elsewhere: to AGPL and its network trigger, to permissive attribution in any UI, and to SSPL, BUSL and Elastic when the software is repurposed as a competing service. This mapping is the guidance given in the `oss-review` skill, which belongs to the ip-legal plugin of Anthropic's claude-for-legal repository.